**Q: Our meetings use a person who types captions by hand. Which Zoom Windows Meeting SDK events relate to that?**

Three callbacks on `IClosedCaptionControllerEvent`, the caption event interface of the Zoom Meeting SDK for Windows, concern manual captions. The Windows captions guide in the Zoom plugin, a partner-built Claude plugin in Anthropic's knowledge-work-plugins repository, declares them like this:

```cpp
virtual void onAssignedToSendCC(bool bAssigned) override;

virtual void onClosedCaptionMsgReceived(
    const zchar_t* ccMsg,
    unsigned int sender_id,
    time_t time
) override;

virtual void onManualCaptionStatusChanged(bool bEnabled) override;
```

`onAssignedToSendCC` is called when the user is assigned to send closed captions. `onClosedCaptionMsgReceived` runs when a manual closed caption is received, and its arguments are `ccMsg`, `sender_id` and `time`. The third, `onManualCaptionStatusChanged`, is called when the manual caption status changes.